**Q: Ever since I started using Claude for M365 on my big forecasting workbook, Excel freezes now and then. I assumed Claude did all its processing somewhere else, so why would my Excel be affected?**

Claude for M365 does its work inside your Office app, so Excel itself carries out the reads, edits and recalculations that Claude asks for. When a file has very large ranges, many shapes, or heavy formulas, the app can slow down or stop responding. This is not unique to Claude. Any heavy task in Office can have the same effect, with or without Claude. Naming the specific sheet and range you want changed, or splitting a big job into smaller requests, reduces the slowdowns.